# Decision guide: which Claude Agent SDK call fits the job?

A TypeScript developer using the Claude Agent SDK can choose between the V1 `query()` function and three V2 functions whose names begin with `unstable_v2_`. The choice depends on how many turns the exchange has and how the code should receive the output.

**You have one question and want the answer as a value.** Use `unstable_v2_prompt()`. It is the one-shot call of the V2 API, and awaiting it gives you the result directly:

```typescript
const result = await unstable_v2_prompt('Question?', { model: 'sonnet' });
```

**You have one prompt and want to iterate over every message.** V1's `query()` fits here. It follows a single prompt flow and behaves as an async generator that yields all messages, so you consume it with `for await`.

**You need a conversation with several turns.** Use the V2 Session API, which is the interface made for multi-turn conversations. Where `query()` is a single generator, a session gives you two separate calls: `send()` for input and `stream()` for output. New sessions come from `unstable_v2_createSession`.

**You need to pick up a session that already exists.** Call `unstable_v2_resumeSession` with the session's ID first and an options object second:

```typescript
await using session = unstable_v2_resumeSession(sessionId, { model: 'sonnet' });
```

| Need | Call |
|---|---|
| One question, result returned directly | `unstable_v2_prompt()` |
| Single prompt, all messages from a generator | `query()` |
| New multi-turn conversation | `unstable_v2_createSession()` |
| Return to an existing session | `unstable_v2_resumeSession()` |